**Comparison: scrolling a mod pane and scrolling the conversation in Claude Code**

Claude Code has separate scroll actions for a pane drawn by a mod and for the conversation. The first set lives in the `Pane` context, active when the pane has keyboard focus. The second lives in the `Scroll` context, available when fullscreen rendering is enabled.

| Movement | Mod pane (`Pane`) | Conversation (`Scroll`) |
| :- | :- | :- |
| Small step up | `pane:scrollUp`, Up | `scroll:lineUp`, `wheelup` |
| Small step down | `pane:scrollDown`, Down | `scroll:lineDown`, `wheeldown` |
| PageUp | `pane:pageUp`, a page | `scroll:pageUp`, half the viewport |
| PageDown | `pane:pageDown`, a page | `scroll:pageDown`, half the viewport |
| Beginning | `pane:top`, Home | `scroll:top`, Ctrl+Home |
| End | `pane:bottom`, End | `scroll:bottom`, Ctrl+End |

In a pane, Up and Down scroll when there are more rows than the pane can show. In the conversation, the mouse wheel triggers the single-line actions.

The page keys are the likeliest surprise. In the conversation, PageUp and PageDown cover only half the viewport height, exactly like `scroll:halfPageUp` and `scroll:halfPageDown`, two unbound actions provided for vi-style rebinds. Moving a full viewport height takes `scroll:fullPageUp` or `scroll:fullPageDown`, and each needs a key assigned first.

`scroll:bottom` does two things: it jumps to the latest message and re-enables auto-follow.

Text selection offers another way to move the conversation. Shift+Up (`selection:extendUp`) and Shift+Down (`selection:extendDown`) extend the active selection by a row and scroll the viewport once the selection reaches the top or bottom edge. The related actions work horizontally: Shift+Left (`selection:extendLeft`) and Shift+Right (`selection:extendRight`) extend by a column, while Shift+Home (`selection:extendLineStart`) and Shift+End (`selection:extendLineEnd`) extend to the start or end of the line.